Test scores stop being an independent check on a Claude-powered app once they start steering edits. Picture a developer in a hill-climbing loop (edit, rerun the fixed eval, repeat) who opens `trajectory/scores.tsv`, sees which test rows dropped last round, and points the next patch at them. That feedback is a leak of the held-out signal. The safeguard is to filter the file down to train rows first and choose focus cases only from what remains. The analyzer subagent proposing the change is also told not to reference test cases.